# Comparison: AI-in-hiring laws tracked by the AI Governance Currency Watch

Anthropic's `ai-governance-legal` plugin, in the GitHub repository anthropics/claude-for-legal, keeps a list of fast-moving areas of AI law in `references/currency-watch.md`. Three state and city entries on that list touch hiring. The table shows their status as the file recorded it in May 2026.

| Jurisdiction | Law | Subject | Status | Verify with |
|---|---|---|---|---|
| New York City | Local Law 144 | Annual bias audit for AEDT in hiring or promotion | In force | NYC DCWP |
| Illinois | AIPA (820 ILCS 42) | Video interview consent | In force since 2020 | IL General Assembly |
| Illinois | HB 3773 (Human Rights Act AI amendment) | No use of AI to discriminate; notice required | In force January 1, 2026 | IL Dept of Human Rights |

The file marks HB 3773 as distinct from AIPA, although both are Illinois laws. AIPA concerns consent for video interviews. HB 3773 bars employers from using AI to discriminate in four kinds of decision: hiring, promotion, discipline and discharge. New York City's entry describes a different kind of duty, a bias audit repeated each year, and covers hiring and promotion.

At the federal level, the file reported that the EEOC's 2023 AI guidance was still in effect as of May 2026, and it said to watch for a notice-and-comment rule. It also cautions that US executive orders change with administrations, so current policy should be verified. Every entry above dates from the file's last verification on 2026-05-10.